The Usage and Cost Analytics API, a beta API for Claude Console and Claude Enterprise organizations, supports filtering and grouping of the token usage and cost that it reports. Available dimensions include model, workspace, API key, and the user or service account behind each request. The API uses the `analytics-usage-cost-2026-08-24` beta header with its `/v1/organizations/analytics/usage` and `/v1/organizations/analytics/cost` endpoints.